**Design note: describing a note twice, for Claude and for Python**

The `save_note` tool in the Claude Cookbook's Pydantic tool use recipe (April 12, 2024, Anthropic Python SDK) states its rules in two places. The `input_schema` in the tool definition is sent to the Claude API and tells Claude what to supply. The Pydantic models stay in the application and check what Claude actually supplied.

| Field | `input_schema` | Pydantic |
|---|---|---|
| `note` | string, required | `note: str` |
| `author` | object, required | `author: Author` |
| author `name` | string, required | `name: str` |
| author `email` | string with `"format": "email"`, required | `email: EmailStr` |
| `priority` | integer, `"minimum": 1`, `"maximum": 5`, `"default": 3` | `priority: int = Field(ge=1, le=5, default=3)` |
| `is_public` | boolean, default False | `is_public: bool = False` |
| `tags` | not present | optional list of strings |

The name and email belong to the `Author` model, and the remaining fields belong to `Note`. The one difference between the two descriptions is `tags: list[str] | None = None`, which exists only on `Note`. A third model, `SaveNoteResponse`, has `success: bool` and `message: str` and describes the tool's result instead of its input.

The second description matters because Claude fills the fields from natural language. In the recipe's test run (its code sets the model to `claude-opus-5-5`), a user asked for a "private note" with priority 4. Claude called `save_note` with `priority` 4 and `is_public` False, plus the note text and the author's name and email, having deduced the visibility from the word "private". The recipe's stated rationale is that defining clear models and validating against them gives the chatbot an extra layer of reliability and safety when it saves notes.